How much did each regional newspaper spend on its headline assistant in October 2026? The developer at their shared parent company needs a short Python script for the answer. Each paper's Claude organization is a child organization, linked under the parent.

The cost endpoint of the Usage and Cost Analytics API (beta) answers it when the client uses a `read:analytics` key created at the parent level:

```python
import anthropic

client = anthropic.Anthropic()

rows = client.beta.organization.analytics.cost.list(
    starting_at="2026-10-01T00:00:00Z",
    ending_at="2026-11-01T00:00:00Z",
    group_by=["organization_id"],
    limit=100,
)

for row in rows:
    print(row.group.organization_id, row.cost.amount)
```

Grouping by `organization_id` splits the default sum into rows per child. `ending_at` is exclusive, so the range stops just as November begins. `row.cost.amount` is a decimal string in cents: `"41280.000000"` means $412.80. The Python SDK sends the beta header and fetches further pages during the loop. Papers with HIPAA readiness enabled, or that have left the parent, won't appear.